Users of a running-coach app read a perfectly good training plan, reply to it, and occasionally hit an error. The logs show a 404 with `thread_not_found`, and each time a backup model had written the plan.

This follows from how message threads (beta header `message-threads-2026-08-12`) interact with server-side fallback on the Claude API. A thread holds the conversation on the server and is tied to a single model. A turn written by a fallback model is therefore not stored. The app receives that response normally and can show it, but this follow-up cannot work:

```json
"thread": {"type": "continue", "previous_message_id": "<id of the fallback response>"}
```

Detect the case through a `fallback_message` entry in `usage.iterations`. Then send the whole conversation, with that response and the runner's reply, in a new create request.